Tom owns the water utility organization inside a regional government's tenant. The tenant administrator set up a link named `workorders` for everybody, but Tom's crews should use a different server address. He looks for a way to adjust it for his people only.

In Claude for Government this link is an inherited connector, a connection to a Model Context Protocol (MCP) server that was added at a level above. Tom can change it for the members at his level unless a level above has locked the **Connectors** card. He goes to **Settings > Config**, opens **Connectors**, clicks **Add connector** and creates one with the same name, `workorders`. The inherited connector's details and stored secret are not copied. He therefore enters the server address, authentication and tool policy again, and he needs any shared header value at hand before he starts.